A board of editors at an encyclopedia publisher wants a preview pane for everything attached to a claude.ai project. The developer's first version sends every attachment ID to one fetch function, and the notes and outlines never load.

Attachments in the Compliance API come in two shapes, named by each entry's `type` field in List project attachments. A `project_file` is an upload whose bytes come from Download file content. A `project_doc` is a plain-text document read through Get project document content. The loop has to choose per entry. In Python, with the two helpers standing for the developer's own wrappers around those endpoints:

```python
for entry in page["data"]:
    if entry["type"] == "project_file":
        download_file_content(entry["id"])
    elif entry["type"] == "project_doc":
        get_project_document_content(entry["id"])
```

These endpoints serve Claude Enterprise organizations only, and the Compliance Access Key needs `read:compliance_user_data`.